ECR image tags in the Claude apps gateway AWS Terraform module (anthropics/claude-code, `examples/gateway/aws/terraform`) are immutable and are scanned on push. ECR is the AWS container registry that holds the gateway image. Immutability means a tag that has been deployed can never be silently re-pointed at different bytes. For production use, the module's README advises one further step: restrict push rights on the repository to the CI or image-promotion pipeline rather than granting them to operator credentials.